An embedded-firmware engineer maintains a networking library in which one protocol handler is compiled only into certain builds. His everyday build leaves it out, and he assumes a security review would skip it too.

The Early Reachability Audit, part of the Claude Security plugin's attack-surface-analysis skill, maps sensitive or complex code that is reachable before authentication, without victim interaction, or before a required protocol transition. It includes compile-time optional code on one condition: any shipped or supported build enables it. The engineer's own build setup doesn't decide the matter.

When such code is included, Claude records the build variant the same way it records the configuration options a path requires: as a note on what is needed to reach the path, never as grounds to prune it. If one supported build of the library contains the handler, the handler is in scope, and its entry names that variant.